**Incident review: test requests retained in a new internal organization**

*Background.* A company that offers Enterprise Frontier Safeguards (EFS, beta) to its customers wanted an internal organization, a separate organization for staff use of Claude. The organization carrying its customers' traffic had Legacy zero data retention (Legacy ZDR) for the whole organization.

*What went right.* The admin accepted the EFS terms before creating the internal organization. That order was required, because Legacy ZDR is copied to a new internal organization only when the terms come first. She then selected the customer-traffic organization in the Verification Portal and followed the setup steps on the **Enterprise Frontier Safeguards** card under **Programs**, knowing that the link this creates can't be undone. The portal said that it would copy ZDR to the new organization.

*What went wrong.* An engineer sent test requests from the new organization before Legacy ZDR was on. Requests sent in that window are retained. The company's other organizations were not affected.

*What was avoided.* Nobody set up EFS or a customer-managed key in the new organization, and nobody turned off Anthropic Human Review there. Doing any one of those before Legacy ZDR is on stops the copy.

*The missing check.* Before allowing requests, the admin should have switched to the internal organization in the Claude Console and reloaded its Data retention page (https://platform.claude.com/data-controls/retention). Under **Policy for new workspaces**, the page shows **Anthropic managed** until the copy is on, and **Legacy ZDR** then replaces it. If Legacy ZDR doesn't turn on, the next step is to ask the Anthropic account team.